An internal auditor at a dental group has two questions: is there a record that the organization-wide HIPAA change was made in Claude, and can the same record show what a member typed in a session last week?

Audit logs answer the first question only. In a Claude Enterprise organization, audit logs record administrative changes, such as applying the unified HIPAA configuration, the organization setting that only the Primary Owner can apply. They don't include session content, so the member's session text won't be found there.

For the second question the auditor needs the Compliance API, which must be on for the organization. It reads chat activity, cloud sessions, and local Claude Code and Cowork sessions for up to 30 days or a shorter retention period. Claude Code sessions aren't captured while the organization has zero data retention for Claude Code.